A script that applies tracked changes to a Word file under Claude's docx skill follows three moves: find the nodes with `get_node`, make the changes, and finish with `doc.save()`. Common operations are covered by high-level methods, while complex scenarios can be handled through direct access to the underlying DOM. The docx skill, shown in Anthropic's November 19, 2025 article on how to create Skills, relies on a Python tool for both levels of access when editing existing documents, and it calls that tool the Document library.